# Decision guide: who should sponsor an MCP SEP?

Formal review of a Specification Enhancement Proposal (SEP), the design document for a Model Context Protocol (MCP) change, requires a sponsoring group. Two groups can take that role.

**Choose the working group in most cases.** The working group whose scope covers the SEP approves it through its own decision-making process. Most proposals start here.

**Treat Core Maintainer sponsorship as the exception.** In general the Core Maintainers will not sponsor SEPs, and the usual case for this route is a proposal that comes directly from them. When they do agree, they designate one Core Maintainer as their representative. That person consults the relevant working groups, but a separate working group approval is not required.

**Neither route is a shortcut.** The review and the acceptance requirements are identical whichever group sponsors the SEP.

**Who is named on the proposal?** The `Sponsor` header identifies the Maintainer or Core Maintainer who acts on the group's behalf:

| Sponsoring group | Who may fill the role | Header value |
| - | - | - |
| A working group | A qualified WG Lead (working group lead) may fill it | `Name (@handle), on behalf of the Transports Working Group` |
| The Core Maintainers | The designated Core Maintainer | `Name (@handle), on behalf of the Core Maintainers` |

The Transports Working Group is only an example, and the header names whichever group agreed to sponsor.

**What if the working group's lead closes the SEP?** A WG Lead is allowed to triage and close SEPs that fall within the group's scope. That action is subject to appeal to the Core Maintainers.